**Q: Users of our debugging assistant watch a spinner while Claude reads file after file. Should I ask for a status line after every single tool result?**

**A:** No, ask only once the silence has lasted a while. An agent on the Claude API can go quiet during a long run of tool calls while a person waits, and the documented fix is conditional. Keep a count of tool-calling steps that showed the user nothing. After several of them in a row, append a turn-scoped system message, meaning a beta instruction marked `"clear_at": "next_user_message"` that lasts until the next user message, and have it ask Claude for an update. The reminder then shows up only when it's needed. Restraint matters for another reason too: Claude Sonnet 5.5 can take frequent text after tool results for a prompt injection.